`allowManagedMcpServersOnly`, paired with `allowedMcpServers` in `managed-settings.json`, locks Claude Code's MCP allowlist to managed settings. The example below allows only the server named `github`. Users can still add MCP servers of their own, but only servers that match the managed allowlist load.

```json
{
  "allowManagedMcpServersOnly": true,
  "allowedMcpServers": [
    { "serverName": "github" }
  ]
}
```